A project manager scheduling a port needs to know when her engineers will be busiest and what happens if the run stops halfway. Anthropic's July 2026 best practices for code migrations with Claude Code address both. First, front-load the human hours. The rulebook, which sets out how code gets translated, and the stress test, a mini-migration that refines those rules, are the most time-consuming parts. Everything after is mostly queues burning down. Second, make the work queue mechanical and resumable, with done meaning "the output file exists on disk." In the translation step, a batch script checks whether each translated file exists and slices the pending files into batches for implementer agents. Because the queue is rebuilt from disk every time, the migration is resumable by construction.